"The Founder's Playbook: Building an AI-Native Startup" is Anthropic's guide for startup founders, and it lists three telltale signs that a founder has become the bottleneck at the Launch stage. Decisions that should take an hour take a week. Support requests pile up because only the founder knows the answer. Operational tasks happen only when the founder remembers to do them. The guide's remedy is an audit of everything the founder personally handles, to identify what can be systematized, what can be delegated and what still merits founder time.